**Archived the workspace too early: should refreshes keep running?**

*I archived our Linked billing app's earlier default workspace before migrating tokens. I figured the refresh job would heal things once a new workspace is set.*

Stop refreshing those customers at once, because a refresh can make things worse. In the Linked billing beta on the Claude API, the default workspace is where customers' own access tokens run, and archiving it too soon has these effects:

| When | With a refresh token | Without one |
| --- | --- | --- |
| Before you choose a new default workspace | Refreshes get `invalid_grant` | The access token stops working within a few minutes |
| After you choose one | A refresh ends the connection | Stays linked |

A job left running after the new workspace is chosen would end connections as it refreshed them.